A backend developer at a travel startup is documenting Workspace settings and wants Terraform to show where retained inference data and transcript copies go, and whether Anthropic's human review applies. Her current configuration doesn't read that information.

The attribute she needs is `inference_data_privacy` in the `anthropic_beta_workspaces` data source of the Anthropic Terraform provider (public beta). Terraform reads it only if `efs-2026-10-01` is in `betas`:

```hcl
data "anthropic_beta_workspaces" "settings" {
  betas = ["efs-2026-10-01"]
}
```

The attribute has three nested parts, and they are not always all filled. `safeguards_storage`, which says where the data retained by Anthropic's safeguards systems goes, is included even if the organization doesn't have External Storage enabled. Each of the other nested attributes, `human_review` and `transcripts_storage`, has a value only if the corresponding feature is enabled.